Zapier's adoption of Claude started at the grassroots. According to Anthropic's Claude Enterprise case study, dozens of Zapier employees, particularly on the Marketing team, were already using Claude for personal productivity before any company-wide rollout took place. Reid Robinson, Lead Product Manager of AI at Zapier, recalled the demand: "Many teams were very vocal about wanting access."